**`POST /v1/dreams/{dream_id}/cancel` (Cancel a Dream)**

`POST /v1/dreams/{dream_id}/cancel` is the Cancel a Dream endpoint in the Claude API's beta Dreams feature. It stops a dream whose status is `pending` or `running`. A dream is an asynchronous job that uses past sessions to produce a reorganized version of a memory store, and `{dream_id}` identifies which one to stop.

```
POST /v1/dreams/{dream_id}/cancel
```